Satispay experimented with autocomplete-style AI coding tools before it adopted Claude Code, but Anthropic's case study reports that those experiments stayed in pockets and never addressed the gap its engineers faced. Fabio Rapposelli, Chief Technology Officer of the Italian payment network, described that gap this way: "A junior engineer facing an unfamiliar service needs help understanding the system, not help finishing a line of code."